A visual-effects studio has its agent's file and shell work carried out by a worker on the studio's render farm. The pipeline team committed a guide to naming shot files at `.claude/skills/shot-naming/SKILL.md` in GitHub and hopes the agent will pick it up from there.

That route is closed in this setup. Claude Managed Agents discovers repository skills by scanning a repository that the session mounts with the `github_repository` resource. Self-hosted sandboxes, where the customer's own worker supplies and runs the file and bash tools, don't support that resource, so they cannot load repository skills. The feature works in cloud sandboxes only, where Anthropic runs the session's container.

To have the shot-naming guide discovered from GitHub, the studio would run those sessions in a `cloud` environment with the repository mounted. Since such skills load as instructions with no review step, the repository must be one the studio trusts.